Highlighting key moments in a recording, generating a meeting summary automatically and asking questions during a meeting are the three AI Companion features that the partner-built Zoom plugin for Claude lists for the Zoom Meeting SDK. Each has its own constant. Recording highlights belong to Smart Recording, whose constant is `SMART_RECORDING`. The automatic summary is Smart Summary, identified as `SMART_SUMMARY`. Putting questions to AI Companion while the meeting runs is the Query feature, written `QUERY`.